**I'm about to submit my Claude Code plugin to Anthropic's directory. Can I find out beforehand whether something will get it rejected?**

Run the validator with the directory profile:

```bash
claude plugin validate ./my-plugin --profile directory
```

With `--profile directory`, the run fails when the checks against Anthropic's directory find a problem that would get a plugin submission refused. The verdict line then starts `Validation failed (--profile directory` and the exit code is `1`. Without the flag, those findings don't change the verdict line or the exit code.

The flag requires Claude Code v2.1.305 or later. The findings come from a subset of the checks that the directory runs on a submitted plugin, so a passing run doesn't cover every check.